**Design Review: Calling Claude on Vertex AI from a Web App**

*Proposal.* The web app's front end collects the user's question and sends it straight to Claude on Google Cloud's Vertex AI. The credentials ship with the front-end code, so no backend is needed.

*Verdict.* Rejected. API requests to Claude on Vertex AI must never be made directly from client-side code.

*Reasoning.* Every request has to carry Google Cloud credentials, which authorize it on Google Cloud, along with the model name, the messages list and max tokens, the limit on how many tokens (small chunks of text) the model can generate. Those credentials are secret. Once they are in code that runs on the client, anyone can see them. A mobile app has the same problem as a web app.

*Required change.* Add a server that the team controls and secures. The app sends user input to that server, and the server makes the request to Vertex as a secure intermediary.

*Options for the server's connection to Vertex.* There are three:

- One of Anthropic's official SDKs, which are provided for Python, TypeScript, Go and Ruby
- One of Google's official Vertex SDKs
- A plain HTTP request

*Reviewer's note.* The team already writes TypeScript, so Anthropic's TypeScript SDK is a reasonable choice. It belongs on the server together with the credentials. Choosing an SDK in the same language as the front end does not make it acceptable to send requests from the browser.